**`headersHelper` for the remote GitHub connector**

`headersHelper` names the executable that supplies credentials for the remote GitHub connector in Claude Desktop on third-party inference. It must write this JSON to stdout, with the actual token replacing `GITHUB_PAT`:

```json
{"Authorization": "Bearer GITHUB_PAT"}
```

The helper should retrieve a fine-grained token for each user from the organization's secrets manager. A single token shared among users makes every session act as that one identity. Never place the token in the entry's `headers` object, because that object is meant for non-secret values.